**Elisa founder rewrote an entire backend in one evening. True?**

That is what the Code with Claude session description on claude.com reports. It lists "a full backend rewrite in one evening because the boundaries were right" among the topics of the talk given by the founder behind Elisa, a project that won a Claude Code hackathon. The stated reason for the short turnaround is the codebase's boundaries: they were right, and the description credits the one-evening rewrite to that. The rewrite appears as part of the talk's wider theme, keeping Claude Code architecturally coherent at about 10,000 lines per day.